**Worked example: thirty prototyping tasks on Notion's task board**

Eric Liu, a product manager at Notion, described to Anthropic how he prototyped new Notion features with a task board that the company built on Claude Managed Agents, Anthropic's APIs for building and deploying agents at scale. The board acts as an orchestrator, meaning that moving a task is what sets the agent to work.

**Setting up.** A person creates a task on the board. Liu had about 30 of them.

**Starting the work.** Moving a task to "ready to start" invokes a Claude session. Liu dragged all of his tasks to start. He said customers can likewise kick off 30 or 40 jobs at the same time, and Notion's platform routes them to the right person for approvals.

**Gathering context.** Claude picks up context from connected pages, the design system, API docs and product requirements documents.

**During the run.** The session streams from Managed Agents into Notion's client without the user seeing that mechanism. What is visible is Claude writing files and Notion pages, updating things and leaving comments the way teammates and other agents can.

**The result.** Liu went to get a snack and came back to find all the prototypes made. He said that even with the early prototype, Notion saw 12 hours of prototyping work collapse into about 20 minutes.

**Refining together.** He then tagged in a teammate, and the two worked on the same output in Notion. This step reflects his argument that collaboration is the challenge of deploying agents at scale. Agents currently feel one-to-one, he said, while teams have approval processes, and human collaboration patterns such as suggested edits, version history and shared knowledge bases turn out to be critical.